A video game publisher owns several studios, each with its own Claude organization. A developer building a shared security scorecard planned to write a mapping table per studio, assuming that each one would label an item such as single sign-on differently.

Security posture, the claude.ai page that compares Claude settings with Anthropic's recommendations, makes that table unnecessary. It evaluates a list of controls and gives each control a result. A control is one recommended setting or practice, with a display name and an identifier. The identifier is the same for every organization.

The Compliance API's current-results endpoint reads one organization per call and gives each listed control's `id`, `display_name`, and result in `rating`. She can join the studios' rows on `id`, for example `sso_enabled`, and use `display_name` as the label.